**AirOps agent runtime: release status**

The AirOps agent runtime is the product that AirOps, a platform for measuring and improving how brands appear in AI search, built on Claude and the Claude Agent SDK, a collection of tools for building agents on top of Claude Code. Anthropic's customer case study on AirOps described the runtime as being in alpha at the time of writing. Alpha customers included Ramp, Carta, Klaviyo, LegalZoom, Xero, Vanta, and AssemblyAI. General availability was planned for May 2026.